**Q: We're rolling out the Claude Office add-in through our LLM gateway with one org-wide config. I assume every deployment needs the Azure admin consent for Entra SSO first?**

No. In the claude-for-msft-365-install plugin, the Entra SSO admin consent is needed only when the add-in manifest sets `entra_sso=1`. Gateway and Vertex setups that use org-wide config don't use Entra, so they can skip it. A second exception applies to organizations that set `graph_client_id`, which points the add-in at their own Entra app: they handle consent directly on that app instead. Deploying the Outlook manifest is a different matter, because Claude for Outlook has its own Microsoft Graph consent that is required even when `entra_sso` is off.